A high school history teacher completes an Anthropic survey and pictures her answers sitting in a box of their own, never connected with anything else in her account. She asks whether that picture is right.

The Supplemental Anthropic Interviewer Privacy Policy, which covers Anthropic research studies, surveys, and interviews, says otherwise. Her responses, together with associated survey metadata, associated account data and participation metadata such as timestamps, make up what Anthropic calls Study Participation Data. Anthropic may combine Study Participation Data with other data from the participant's account, and the stated purpose of that combination is aggregated analysis. She should not assume, then, that her survey answers are always analyzed apart from the rest of her account's data.